A table of contents in a Word file built with the `docx` JavaScript library depends on one value in each overridden heading style. The count starts at zero, so first-level headings get 0, second-level headings get 1, and deeper levels continue the sequence. A second-level example:

```javascript
{ id: "Heading2", name: "Heading 2", basedOn: "Normal", next: "Normal", quickFormat: true,
  run: { size: 28, bold: true, color: "000000", font: "Arial" },
  paragraph: { spacing: { before: 180, after: 180 }, outlineLevel: 1 } }
```

That value is `outlineLevel`, which docx-js.md in Anthropic's Resume Generator demo marks as required for the table of contents.